A couple dozen solar customers were stuck waiting on permit action because emails about their projects had gone unprocessed for three weeks on average, a backlog that the Freedom Forever team hadn't fully grasped. The stalled cases came to light, and were moved ahead, during a backfill run over earlier email. Anthropic's case study credits the discovery to Freedom Forever's permit email processing agent, built on Claude Agent SDK.